The child thread limit in Claude Managed Agents (beta) allows a session no more than 25 child threads at a time. Subagents, the agents to which the session's agent delegates tasks, each work in their own session thread, and a thread counts whether it is busy or idle. Two kinds of thread fall outside the tally: those of an advisor (a model consulted for guidance) and those of a workflow run (a background program that runs many agents).